**Found `max_uses_exceeded` in a response. What produced it?**

*I inherited a service built on the Claude API. In the logs there's an `advisor_tool_result` block with no advice in it, only an error code. A teammate says it's a limit on the whole conversation.*

The limit is per request, and your own tool definition sets it. The advisor tool (beta) lets the request's model, called the executor, consult a more capable advisor model. Its optional `max_uses` field caps how many consultations one request may make:

```json
{"type": "advisor_20260301", "name": "advisor", "model": "claude-opus-5-5", "max_uses": 2}
```

Once the cap is exceeded, the `content` of the `advisor_tool_result` block is this error object:

```json
{"type": "advisor_tool_result_error", "error_code": "max_uses_exceeded"}
```

Raise `max_uses` if your requests need more consultations.